A freshly issued access token becomes readable to agent code when the client that requested it runs inside a Claude Managed Agents sandbox, even though the secret behind it was vaulted. The real secret is inserted only into outgoing requests, and the service's reply, token included, arrives as sent. This affects OAuth client-credentials grants and any other exchange of a secret for a session token. The cause is the outbound-only substitution of `environment_variable` vault credentials. The safe approach is to obtain the token yourself and vault that token.